# `inferenceVertexWorkforceAudience` combined with `interactive`

`inferenceVertexWorkforceAudience` is a Vertex AI key in Claude Desktop configuration that used to imply Workforce Identity when paired with `inferenceCredentialKind: "interactive"`. Claude Desktop v1.40609.0 (2026-08-27) deprecated that pairing. For Workforce Identity, administrators set:

```
inferenceCredentialKind: "workforce"
```

If Google sign-in is meant, they remove the audience instead. After October 7, 2026, 12:00 PM Pacific Time, the audience no longer implies Workforce Identity, and `interactive` needs `inferenceVertexOAuthClientId` or inference does not start.